# `it doesn't work with an API key helper`

`it doesn't work with an API key helper` is a reason Claude Code prints when Code Mode, the experimental feature in which Claude writes JavaScript to make tool calls, didn't start. Clear it by removing three things: `apiKeyHelper`, `ANTHROPIC_AUTH_TOKEN`, and any `Authorization` or `X-Api-Key` header inside `ANTHROPIC_CUSTOM_HEADERS`. With those gone, either sign in or set `ANTHROPIC_API_KEY`, and then start a new session.